**`~/.claude/plugins/` and the Agent SDK**

`~/.claude/plugins/` is the place to check for plugins that were installed through the Claude Code CLI, for example with `/plugin install my-plugin@marketplace`. Such a plugin is still usable in the Claude Agent SDK: find its installation path there and pass that path in the `plugins` option. Write the path out in full, because the SDK doesn't expand tilde paths, and it skips a plugin whose path doesn't exist while the session continues. The path below is a placeholder, shown in TypeScript.

```typescript
plugins: [{ type: "local", path: "/absolute/path/to/my-plugin" }]
```